**Comparison sheet: what changes when the cloud platform for Claude changes**

A consultancy that deploys the same Claude application for different customers keeps this sheet. The first difference is the SDK client class, since every cloud route has its own.

| Route | Client class |
| --- | --- |
| Claude Platform on AWS | `AnthropicAWS` |
| Claude in Amazon Bedrock | `AnthropicBedrockMantle` |
| Amazon Bedrock through `bedrock-runtime` (legacy) | `AnthropicBedrock` |
| Claude Models on Google Cloud (Anthropic managed) | `AnthropicGoogleCloud` |

Three of the four rows are on AWS, so the statement "the customer uses AWS" does not identify the client. The consultant has to ask which route the customer means.

Setup differs as well. Claude Platform on AWS has documentation of its own, apart from Claude in Amazon Bedrock, and five topics shape its configuration:

1. SigV4 auth, the AWS method of signing requests.
2. The precedence order among credentials.
3. Short-term API keys.
4. The `workspace_id`.
5. Region requirements.

A feature can also carry platform-specific rules. User Profiles, which lets requests be attributed to profiles, is an example: its `platforms` page gives the rules for each cloud platform, so an attribution design that was written for one customer is checked again for a customer on another route. A neighboring page, `check-eligibility`, covers which customers are eligible for zero data retention. Both are linked from the User Profiles page at `https://platform.claude.com/docs/en/manage-claude/user-profiles.md`.